**`kind()`, `error_code()`, `is_client_error()` and `is_server_error()` in Rust**

These four methods narrow `CallError::Api(error)`, the pattern for every error response in the Claude API Rust SDK. `error_code()` targets one error code, `kind()` one HTTP status, `is_client_error()` all 4xx responses and `is_server_error()` all 5xx responses. A status that has no `ApiErrorKind` variant is handled by comparing `error.status()`.

```rust
match err {
    CallError::Api(error)
        if error.error_code() == Some(&ErrorCode::EnforcedSpendLimitReached) => {}
    CallError::Api(error) if error.kind() == ApiErrorKind::RateLimit => {}
    CallError::Api(error) if error.is_client_error() => {}
    CallError::Api(error) if error.is_server_error() => {}
    _ => {}
}
```